Marcus configured his Claude Code runner to keep sessions alive while their background exports finish, and now he wants proof that the arrangement works.

The runner's log provides it. On a Claude Code self-hosted runner (public beta on Team and Enterprise plans) started with `--hold-idle-file`, which requires v2.1.311 or later, he first checks that the hold file's modification time stays under three minutes old while the exports run. When a session's idle time from `--release-idle-session-min` runs out, the log should show `idle release held`.

If that line is missing, Marcus looks at the `watchdog config` line the runner logs at startup. Its `leftover-hold=` value shows the file and the cap, or explains why nothing is held.